`domino-data-sdk` is a component of the Domino Data Lab plugin for Claude that covers the `domino-data` Python SDK, also identified as `dominodatalab-data`. The SDK is used for programmatic data access in Domino. The marketplace listing names three parts of it that the component covers: `DataSourceClient` for SQL queries and object storage, `DatasetClient` for dataset files, and `TrainingSets`.